A small studio runs an agent that refactors game-level scripts overnight. The founder wants each run held to a fixed dollar amount and has begun sketching a Rust task that would tally costs on the side.

Claude Managed Agents (beta) offers a session budget for this, which is a spending cap attached to the session at creation. In the Rust SDK it takes two steps. Build a `BetaMonetaryAmount` with an amount and a currency, then wrap it with `BetaManagedAgentsBudget::limit` and chain it onto the `SessionCreateParams`.

```rust
use anthropic::types::beta::sessions::{BetaManagedAgentsBudget, SessionCreateParams};
use anthropic::types::beta::{BetaCurrency, BetaMonetaryAmount};

let cap = BetaMonetaryAmount::builder().amount("2500").currency(BetaCurrency::Usd).build();
let params = SessionCreateParams::builder()
    .agent(&agent_id)
    .environment_id(&environment_id)
    .build()
    .budget(BetaManagedAgentsBudget::limit(cap));
let session = client.beta().sessions().create(params).await?;
```

The amount is a string in cents, so this session is capped at $25.00. The cap has to be in these parameters, because a budget can't be added once the session exists.